At a regional logistics company, Daniel handles the books. A developer tells him the team will start using Claude through a new Claude Console organization, and Daniel pencils the cost in as a bill arriving after the first month of use, the way the electricity bill does.

The timing runs the other way. Usage credits for the Claude API are prepaid billing: the organization purchases credits first and uses the API afterward. Daniel should therefore plan for a payment at the start. Buying the credits means filling out additional information about the organization and its use case, entering payment details, and funding the account. Both the Claude API and Workbench depend on that balance. Should the company need monthly invoicing, Daniel can contact Anthropic for further information about it.